# Worked example: writing a REVIEW.md for Code Review for Claude Code

A backend team on a Team plan has enabled Code Review for Claude Code, the feature that posts findings as inline comments on GitHub pull requests. (Code Review is offered on Team and Enterprise plans and is unavailable when zero data retention is enabled.) The team has two complaints. New API routes keep merging without integration tests, and comments on generated code waste reviewers' time.

The first gap is expected, because by default Code Review looks for bugs that would break production rather than missing test coverage or formatting preferences. To change what gets flagged, the team creates a file named `REVIEW.md` in the root of the repository:

```markdown
# Review rules

## Always flag
- Any new API route must have an integration test.

## Skip
- Don't comment on generated code.
```

Committing the file is the whole setup. Code Review auto-discovers `REVIEW.md` at the repository root and needs no configuration for it.

The example uses two of the four kinds of content that `REVIEW.md` is meant to carry: things that should always be flagged and things that should be skipped. The team could later add the other two, which are company or team style guidelines and language- or framework-specific conventions that linters don't cover.

`REVIEW.md` is one of two files that Code Review reads for guidance, the other being `CLAUDE.md`. Each adds to the default correctness checks, so the team's two new rules operate alongside the normal search for bugs.